**Our MCP server is on the same internal network. Shouldn't it just connect?**

*We self-host Claude Managed Agents, so I figured internal hosts were reachable by default. The agent has none of that server's tools.*

Don't assume it. For an MCP server inside your network, check that your Managed Agents server is allowed to reach a private address. A session that can't reach an MCP server continues without its tools, which matches what you see.

Once that's corrected, send the session a message, since most failed connections are retried on each turn. Some failures are never retried, so start a new session if the tools remain missing.

Authentication is a separate check. After a `401` error, give the new session a vault holding the MCP server's credential.